# Troubleshooting: "Template not found" in the email-agent demo

**Applies to:** one-click chat actions in the email-agent demo, a TypeScript project in anthropics/claude-agent-sdk-demos, as designed in its Actions Specification (v2).

**Symptom.** An action returns `success: false` with a message of the form `Template "..." not found. Available templates: ...`.

**Cause.** An action instance (a button that the agent created during conversation) refers to its template by `templateId`, and no template with that ID exists. This check produces the message:

```typescript
if (!template) {
  return {
    success: false,
    message: `Template "${templateId}" not found. Available templates: ${availableIds.join(", ")}`
  };
}
```

**Fix.** Compare the quoted ID with the list after "Available templates:", which holds the valid template IDs. Use one of those, or add the missing template under `agent/custom_scripts/actions/`.

**If the wording differs.** An invalid template is one of three handled error cases. The other two are missing or invalid parameters (the message starts with `Invalid parameters:`) and handler errors (it starts with `Action failed:`). Each of them returns a result object with `success: false` and an explanatory `message`.

**Where to look for history.** All action executions are written to `.logs/actions/{date}.jsonl`. These JSONL files live in `agent/custom_scripts/.logs/actions/` and serve both debugging and auditing.

**Making later failures easier to handle.** Error messages in your own actions should be clear and actionable, in the way this one lists the IDs that would work. Design handlers (the async functions that carry out an action) to be idempotent when possible, meaning that a repeated run has the same effect as a single run.